Noor, a student, built a small weather app over the weekend and made her repository's very first commit. She wants it checked for bugs, but there is no earlier version to compare it with.

On Claude Code v2.1.277 or later, ultrareview, the research preview cloud code review, handles a first commit by reviewing every file in it. It does so only after she confirms in the launch dialog, so she runs it in an interactive session:

```text
/code-review ultra
```

The `claude ultrareview` subcommand and `claude -p` refuse a first commit and point to an interactive session instead. If Noor has untracked files, ultrareview refuses and tells her to `git add` the ones she wants reviewed. The usual size limits apply, which by default are 500 changed files and 8,000 changed lines, although the exact values can change.